Telling a PHP client where to call Claude takes a differently spelled argument on each cloud. A Google Vertex AI value such as `'global'` is passed, next to the project ID, when the Anthropic PHP SDK's Vertex factory method runs: `Vertex\Client::fromEnvironment(region: 'global', projectId: 'my-project-id')`. An Amazon Bedrock value such as `'us-east-1'` is passed to a constructor: `new MantleClient(awsRegion: 'us-east-1')`. So Vertex uses the plain name `region:`, while Bedrock's name is `awsRegion:`.